The Console agent builder, the Claude Console's visual interface for creating and configuring agents, carries beta status on every model. The API that it serves, Claude Managed Agents, is also in beta, and it is offered on the Claude API and on Claude Platform on AWS. The status is identical on both platforms, and the required beta header is `managed-agents-2026-04-01`.